**Nightly job, nobody watching: what happens to calls that need confirmation?** *Some tools in my Claude Managed Agents (beta) workflow session use `always_ask`. I figured an unanswered call would eventually time out.*

A paused call waits indefinitely unless your client answers it. Calls pause for confirmation under `always_ask`, or under `auto` when there is no determination. A loop that only tracks workflow runs and answers allowed custom tools leaves them waiting.

Add a branch that answers each `agent.tool_use`, `agent.mcp_tool_use` or `agent.custom_tool_use` event whose `evaluated_permission` is `ask`. For your unattended nightly job, the answer should be deny. Never write a branch that allows every call, because it would turn `always_ask` into always allow.